An architect named Ruth is sketching a Zoom App for recruiters. She needs to know the ways it can get data from Zoom, what unlocks each one, and how risky each is.

The Zoom Apps security guide in the partner-built Zoom plugin (anthropics/knowledge-work-plugins) describes three data access layers. The contextual SDK gives meeting context, user info and UI controls. It is authorized by `config()` capabilities and rated low risk because it is scoped to the current context. The server-side REST API reaches the full Zoom API for users, meetings and recordings. It is authorized by OAuth access tokens and rated medium risk for its broader data access. `X-Zoom-App-Context` supplies user identity and meeting info through client secret decryption, and it is rated low risk as read-only identity. Ruth can label each planned feature with the layer that it needs.